**Launch is next month and I'm worried about throughput caps. Are they fixed, and who owns them?**

*We're about to shift production traffic onto Claude Models on Google Cloud (Anthropic managed), and my instinct was to ask Google about capacity.*

The caps you mean are rate limits, and you can request higher ones. For Claude Models on Google Cloud (Anthropic managed), the Anthropic-run Claude API reached through a Google Cloud project, rate limits belong to Anthropic Support (https://support.claude.com/en/articles/9015913-how-to-get-support). Google Cloud Support covers a different set of topics: your Google Cloud account, access, and billing. Check this offering's rate limits before you move production traffic, whether you're coming from an existing Anthropic organization or from Claude Models on Google Cloud (Google managed).